**Where a `browser_state` block may appear**

`browser_state` is the content block that tells the Claude API about open tabs and state changes in the browser use tool (`browser_toolset_20260801`). It is accepted on a result that answers a browser member call, provided that result isn't marked `is_error: true`, and a result can hold at most one. Besides it, member results allow just `text` and `image` blocks. A misplaced or repeated block, or any other block type, results in `invalid_request_error`.